A small agency's operations lead kept copying drafts between her Microsoft 365 work and a browser tab, believing the website was the only place to reach Claude Fable 5.2. Claude Fable models (Fable 5.2, Fable 5.1, and Fable 5) can be accessed in eight products: Claude on the web, Claude Mobile, Claude Desktop, Claude Cowork, Claude Code, Claude Design, Claude for Microsoft 365, and Claude Tag.

Claude for Microsoft 365 is on that list, so she can use Fable models there. A paid plan is required, since the Free plan doesn't offer them. Two products have version conditions: Cowork needs the latest version of Claude Desktop, and Claude Code needs a minimum version that differs for each Fable model.